**Anthropic's Support team: contact routes for Claude API users**

Anthropic's Support team can be reached by Claude API users in two ways. The first is the message icon, found in the bottom right of the Claude Help Center. The second is the "Get help" option in the Claude Console, which a user selects after clicking their initials in the lower left corner of their account.